A home-renovation estimator lets its main agent ask a second model for opinions on tricky quotes. Since adding that step, jobs hit their spending limit earlier, and the developer had assumed the second opinions were counted separately.

In Managed Agents (beta), that second model is the advisor, set in the agent's multiagent configuration. Advisor consultations count against the same session budget as the session's threads, and they are priced at the advisor model's rates. The cap in `max_list_cost` therefore has to cover the consultations too. For example, `{"amount": "500", "currency": "USD"}` gives $5 for threads and advisor combined.

The choice of advisor model also matters. A budget can track only what the platform can price, so the advisor must use a model with a public list price. Otherwise, creating the budgeted session fails with a 400 error stating that no list price is available for the model.